**Does the setup component pick up a corrected domain when the server certificate is ours? Also, how would I know which certificate type a manifest-based install has?**

Setup doesn't run when you deploy a corrected domain or ID on a Claude Enterprise MCP tunnel that uses your own server certificate. Removing the stored domain and rerunning setup belongs to the other path, for certificates that setup issues.

On the second question, an install made with `kubectl apply` always uses its own server certificate. Your steps are to check the certificate against the correct domain, renew it if a check fails, apply the change in the cluster, and test with a tool call. Research preview tunnels in claude.ai need release 3.0.0 or later for this procedure.